Screening charts for a study, a clinical trial coordinator has to separate illnesses that patients have now from illnesses they had years ago, and her team wants the results as FHIR. In Anthropic's anthropics/healthcare repository, the clinical-note-extract skill marks each finding with `temporality`, an axis that records when the note places it: `current`, `historical` or `hypothetical`.

The skill's optional FHIR export carries two of those values into `Condition.clinicalStatus`. A finding marked `historical` becomes `inactive`, and a finding marked `current` becomes `active`.

```
temporality: historical  →  Condition.clinicalStatus: inactive
temporality: current     →  Condition.clinicalStatus: active
```

A past illness and an ongoing one thus end up with different clinical statuses. The third value, `hypothetical`, is handled separately: according to the skill it has no native field, so it is omitted or expressed with a `RiskAssessment` resource.